Developers integrating the Zoom iOS Meeting SDK are advised to write their own integration delta notes per release, recording how their integration changes from one SDK version to the next. The stated reason is that the package's changelog file does nothing more than link externally. Both the observation and the advice come from the drift notes in the iOS versioning and compatibility reference of the partner-built Zoom plugin for Claude, in the anthropics/knowledge-work-plugins repository.